**Q: In Sentry API paths I've been assuming organizations and projects are given by numeric ID, the same as issues. Is that right?**

No. In the Sentry REST API paths listed by the `sentry-api` skill in Anthropic's claude-tag-plugins repository, organizations and projects are identified by slug, a string name. The placeholder `{org}` is the organization slug, such as `acme`, and `{project}` is the project slug, such as `backend`. Issues are the ones with a number: `{issue_id}` is the issue's numeric ID. Events use a third form, since `{event_id}` is the event's 32-hex-character ID.

A project path for those example slugs looks like this:

```
GET /api/0/projects/acme/backend/
```

On the trailing slash, the skill's reference notes that most endpoints accept one and a few require it.